Regular expressions keep breaking at a coffee roastery, where a Rust script asks Claude to read café owners' notes and then scrapes the product and price out of the prose reply.

Structured outputs remove the scraping. In the Anthropic Rust SDK, which is in beta, `parse()` is called in place of `create()`. It makes Claude reply with JSON that matches a Rust type and deserializes it. The SDK's `schemars` Cargo feature must be enabled.

```rust
// cargo add anthropic schemars serde --features anthropic/schemars,serde/derive
#[derive(serde::Deserialize, schemars::JsonSchema)]
struct Order {
    product: String,
    /// Unit price in dollars
    price: f64,
}

let question = MessageParam::user("Extract the order: one bag of espresso beans for $18");
let params = MessageCreateParams::builder()
    .model(Model::ClaudeOpus5_6)
    .max_tokens(1024)
    .messages([question])
    .build();
let reply = client.messages().parse::<Order>(params).await?;
let Order { product, price } = reply.parsed_output?;
```

The typed value sits in `reply.parsed_output`, which is unwrapped with `?`.